Priya builds desktop software for a tutoring company, and she wants online lessons to appear inside her own Windows application, laid out her way. She is looking for a worked C++ starting point.

The Zoom plugin for Claude, kept in the `partner-built` folder of Anthropic's knowledge-work-plugins GitHub repository, has one. Its Zoom Meeting SDK (Windows) skill includes an example titled "Custom UI Video Rendering". The C++ app in that example does five things. It creates its own Win32 window. It uses `ICustomizedVideoContainer` for video that the SDK renders. It shows an active speaker element that automatically follows whoever is talking. It shows gallery elements for each participant. It handles screen sharing through `ICustomizedShareRender`.

For Priya, the tutor who is speaking would fill the active speaker element, the students would appear in the gallery, and a shared worksheet would go through the share render.